**Why the homework app looks frozen**

Students using Tomás's physics tutoring app keep reporting that it "hangs" after they submit a question such as "What is quantum computing?" Tomás checks his logs and finds no errors. Every answer eventually arrives.

The cause is the standard, non-streaming way of calling the Claude API. His server sends the user's message to Claude and waits for the complete response before it sends anything back to the client app. Generation can take 10-30 seconds, and throughout that delay the student gets no feedback that anything is happening.

Response streaming removes the silent wait. Claude sends the reply in small pieces, and the server can forward each one to the app as it arrives. In the Claude Python SDK, Tomás enables it by adding `stream=True` to his `client.messages.create` call, or by switching to `client.messages.stream`.